**Briefing: What Leaves the Device and What Agents Can Read in Minutes Conversation Memory**

*Subject.* Minutes Conversation Memory is a Claude marketplace plugin that keeps meeting recordings and transcripts on the user's machine and lets connected AI agents recall them. The claims below come from its marketplace listing.

*Audio and text follow different rules.* The listing says Minutes never uploads audio. Meeting text can leave the device, but only when the user explicitly sends policy-authorized context (content that the access policy permits) to a connected cloud agent or summarizer.

*Restricted meetings are hidden by default.* An agent's results leave out any restricted meeting. Explicit access to one has three requirements, all of which apply:

1. a trusted launch policy,
2. a per-call request,
3. a durable audit record.

*Each file carries its own consent record.* Minutes writes consent provenance into every file and applies sensitivity gating that agents must respect. The content governed this way includes diarized speaker labels (labels showing who spoke), structured action items and structured decisions. Search over the user's own markdown is described as policy-safe.

*The built-in chat works under policy too.* Minutes has a native chat panel that recalls policy-authorized meetings. Responses arrive by token streaming, and the panel's search is both read-only and policy-bound.